Only three products appear on the plugin activity endpoint of the beta organization Analytics API on the Claude platform: `claude_code`, `cowork` and `chat_cowork_unified`. Getting one row per (plugin, product) pair takes `group_by[]=product`; one row per (plugin, user) takes `group_by[]=user_id`; one row per (plugin, group) takes `group_by[]=rbac_group_id`. Each row identifies its slice through a flat `product`, `user_id` or `rbac_group_id` key, and its counts cover that slice alone. These rows are `BetaAnalyticsPluginActivity` objects.